# Decision guide: built-in browser or Claude in Chrome?

Claude can browse in the built-in browser that comes with Claude Desktop, or in your own Chrome through the Claude in Chrome extension. Four questions help you pick.

**Is the page already open?** Choose Claude in Chrome for a page you have in front of you. Choose the built-in browser for work you want to hand off.

**Where are your logins?** Claude in Chrome acts with the accounts you're already signed in to. The built-in browser has the accounts you sign in to inside it or import.

**Do you want to install anything?** The extension must be installed before Claude in Chrome works. The built-in browser has no setup.

**Will you start tasks from the web or a phone with Claude in Chrome?** From the web, Chrome must be open with the extension signed in. A connected computer isn't needed, except when your organization requires trusted devices or when you have the legacy layout, whose message box shows **Chat** and **Cowork**. From a phone, the conversation needs a connected computer, though the desktop app can be closed.

## If you make no choice

People who already use Claude in Chrome keep it as their default. For everyone else, the default is the built-in browser.

## Making an exception

To use the other browser once, ask for it by name in your request, for example "Use Claude in Chrome to summarize the report I have open." When the named browser isn't available, Claude says so and asks before it switches. When you name neither, Claude carries on with whichever one is available.